Ashby's plugin for Claude supports both inquiry and action on recruiting data. A user can ask questions and dig into hiring data, and can also act directly from the conversation. The Claude marketplace listing for Ashby gives three forms that such action takes: adding notes, moving stages and sending emails.